**I built my agent months ago on Claude Platform on AWS with no IAM role. I'll just add the role in the Claude Console before scheduling it, yes?**

That won't work, for two reasons. An agent's role, given in the `execution_identity` field, can be set only at the moment the agent is created, and the Claude Console can't set it. Since scheduled deployments (the beta Claude Managed Agents feature for cron-driven sessions) need that role on Claude Platform on AWS, create another agent with `execution_identity` set like this, using your role's ARN:

```json
{"type": "aws_role", "role_arn": "arn:aws:iam::123456789012:role/example-role"}
```

Then create the deployment for the new agent. Trying it with the old one returns a 400 error.